**Is it true that people had mobile apps to show by the end of PwC's hour-long Claude Code session?**

According to PwC partner Ussama Baggili, yes. He told Anthropic that by the time the hour finished, participants were posting screenshots in the team chat of mobile apps they had built with Claude Code. Two earlier milestones came first. Within 15 to 20 minutes, people had initial draft RFP responses, meaning replies to requests for proposals, ready for their review. Another 15 to 20 minutes produced their functional and technical draft specs. The documents were drafts, and Baggili allowed that the outcome might not have been perfect, though he said people left positive and optimistic.